Two Bundles with identical contents appeared after a museum's web developer let her HTTP wrapper resend a timed-out creation call. She had added a unique retry token to the request and expected the server to drop the second copy.

She was calling the Claude Tag API, a beta for Claude Enterprise organizations that manages Claude Tag in Slack. None of its endpoints takes an `Idempotency-Key`, so her token protected nothing. Creating a Bundle (the resource whose ID starts with `capp_`) is the single change that is unsafe to repeat: each repeated create request produces another Bundle.

The fix is to exclude Bundle creation from blind retries. When that request times out or comes back with a `5xx` error, the wrapper should pause briefly and list the organization's Bundles. It resends the create request only if the new Bundle is missing from that list.